Booking an appointment, handing over to a person, transferring a call, starting a workflow, sending a text and following up automatically are examples of actions a GoHighLevel AI agent can be given. To add such an action, or to modify one an agent already has, the AI Agents for GoHighLevel plugin from MakeBox provides the `set-agent-actions` skill.